Drafts, slide decks, posts and proposals accounted for 16.4% of the Claude Cowork sessions that Anthropic sampled in May 2026. Anthropic noted that people in marketing, communications, business development and project management, among others, are likely to do this synthesis-intensive business communications work with Cowork. Only business process and operations was larger, at 33.4%, more than double. The second-place category was called content creation and copywriting.